Nothing has failed on the cluster behind a craft brewery's batch-tracking assistant: the first install went through, and so did every upgrade. Even so, a troubleshooting step tells the developer to run initialization once more, and the brewery signs with a certificate authority (CA) that it supplied itself.

For a Claude Enterprise MCP tunnel on Helm, this is the case in which neither the first install nor an upgrade failed. The developer leaves the release installed and applies the change. Because the install uses its own CA, one more flag is needed to make setup run, placed after `-f values.yaml`:

```
-f values.yaml --set setup.force=true
```

The `mcp-tunnel` Secret must be kept throughout, as it can hold a CA already on the tunnel, which setup keeps. The flag is for your own CA. With your own server certificate as the certificate option, setup doesn't run.